**How a disclosure reaches the shopper in the commerce-agents shopping agent**

Displaying a disclosure through the shopping agent of anthropics/commerce-agents depends on two things. First, `enable_disclosures` has to be in effect, because without it the tool for this purpose is never registered. Second, what fills the component comes from `StorefrontBackend.get_disclosure`, in keeping with the repo's rule that the server joins the facts a frontend renders. The presentation component, a tool that renders UI, that works this way is `present_disclosure`.